A ticket lands on a contractor's desk: add Claude to a client's sports-statistics app through "Claude Models on Google Cloud". She pulls up her notes on Vertex AI features and starts estimating, without asking which words follow that name in parentheses.

Two offerings share the name. "Claude Models on Google Cloud (Google managed)" is what Anthropic's docs call Claude on Google Cloud Vertex AI. "Claude Models on Google Cloud (Anthropic managed)" is a separate offering.

Her notes apply only to the first. If the client means Google managed, the Vertex AI statuses hold: web search is limited to the basic `web_search_20250305`, and web fetch is not supported. If the client means Anthropic managed, Vertex AI availability doesn't tell her what works, and she has to check that offering's features separately before estimating.